Messages and tool confirmations reach a Claude Managed Agents session through a single call in Go, so one small wrapper can serve both. The call is `client.Beta.Sessions.Events.Send` in the Anthropic Go SDK's beta namespace, and the payloads differ only in which field of `BetaManagedAgentsEventParamsUnion` is populated. Set `OfUserMessage` to talk to the agent, or `OfUserToolConfirmation` to allow or deny a paused tool call.

```go
send := func(ev anthropic.BetaManagedAgentsEventParamsUnion) error {
    _, err := client.Beta.Sessions.Events.Send(ctx, session.ID, anthropic.BetaSessionEventSendParams{
        Events: []anthropic.BetaManagedAgentsEventParamsUnion{ev},
    })
    return err
}
```